The maintainer of a home repair quoting app would rather not add beta headers to production requests. He still wants customers to see notes from the `claude-sonnet-5-5` agent, such as why it is pulling lumber prices before labor rates.

Claude Sonnet 5.5 offers a route for this. Setting thinking `type: "between_tools"` needs no beta header. Under it, each `thinking` block that has text is a progress update, meaning a note Claude writes between tool calls, and the response holds no reasoning blocks at all.

The app can therefore display any non-empty `thinking` block and show nothing for empty ones. On Claude Sonnet 5.5, only notes longer than a sentence or two become updates, so shorter remarks still arrive as `text` blocks. The alternative setting, `display: "updates"`, does require the `thinking-display-updates-2026-08-18` beta.